**Questions from a parent organization's administrator about transparency logs**

These answers concern the transparency log, a beta part of Access Transparency, which is available to eligible customers. The log is an append-only, signed record of Access Transparency events, read through the Compliance API.

*We have a parent organization and four children. Must each child issue us its own API key?*

No. A single parent-organization key can read the log of any child organization, provided that child is enrolled. The arrangement covers enrolled children only.

*How does a request say which child's log we want?*

It passes the `organization_id` parameter. With a parent-organization key, that parameter picks out the enrolled child whose log is read.

*Since one key reaches everything, can we verify all four children in one pass?*

No. The key is shared, but the logs are not. Every child has a log of its own, identified by its own origin, a fixed string of the form `axt.anthropic.com/<organization UUID>`. Four children therefore mean four separate verifications, each with its own state.

*Do we have to write the verifier ourselves?*

Anthropic publishes an open-source verifier called `axt-verify` at https://github.com/anthropics/axt-verify. If you feed its `events FILE` mode an export that mixes several children, every event from an organization other than the one named by `--org` fails. Split the export by organization first, and check each part with its own `--org`.

*One child's transparency log endpoints all return `404`. Is the key wrong?*

Not necessarily. A log is created when the first Access Transparency event is recorded for the organization after enablement, and until then every transparency log endpoint returns `404`.